No matter how much overall budget Claude Code's skill listing has, each skill gets at most 1,536 characters there for its `description` and `when_to_use` fields taken together. The skill listing is what tells Claude which skills are available, so lead with the skill's main use case and trim the remaining text. If you need a different per-entry limit, change it with the `skillListingMaxDescChars` setting.